Trust-and-safety staff at a chemistry-lab notebook vendor want a queue of flagged conversations, so a backend developer goes looking for an endpoint that lists them. The product serves Claude to research groups through Amazon Bedrock under Enterprise Frontier Safeguards (EFS), which keeps retained prompts and responses in customer-controlled storage.

These flags are Safety Cases, raised when automated review finds possible misuse. On Bedrock they come only as files, so the queue has to read from the storage bucket. Each Case file appears under `review-cases/` and lists the flagged transcripts.

Whoever holds the bucket investigates and, within 7 calendar days of the Case's arrival, saves a response as `review-responses/CASE_ID.json`:

```json
{
  "schema_version": 1,
  "case_id": "<id from the Case file>",
  "submitted_at": "2026-12-17T19:12:40Z",
  "determination": "no_violation",
  "policy_categories": [],
  "verdicts": []
}
```

A response with any other fields is dropped.